No API key and no token-exchange code are needed in a Python script that runs inside a GitHub Actions job federated to the Claude API with Workload Identity Federation (WIF). The job supplies five environment variables (the rule, organization, service account and workspace IDs, plus the path of GitHub's token file), and the step runs `pip install anthropic` first. What picks those settings up is the argument-free constructor `anthropic.Anthropic()`, after which `client.messages.create` is called as usual, here with `claude-opus-5-6`:

```python
import anthropic

client = anthropic.Anthropic()  # reads the five federation variables

message = client.messages.create(
    model="claude-opus-5-6",
    max_tokens=1024,
    messages=[{"role": "user", "content": "Hello, Claude"}],
)
```